The spec review in Claude Academy's AI-native SDLC playbook is done by the same product owner who requested the spec. Claude has written spec.md, the requirements and design spec, from intent.md, the file recording the request. The product owner compares the spec with the original idea and asks two things: whether the spec solves the stated problem, and whether each open question from intent.md has been either answered or carried forward.